A developer who wants Claude's help with a serverless application on AWS, without leaving the editor, can find a plugin for that purpose in the Claude plugin marketplace. It covers five activities: designing the application, building it, deploying it, testing it and debugging it, all with AWS Serverless services. The plugin is called AWS Serverless, and its page is claude.com/marketplace/plugins/aws-serverless.